**Getting HTTP 400 from the Claude API right after adding a `Thinking` field in Go. The code compiles fine. What should I check first?**

Compare the thinking variant you sent with the model ID, because the Anthropic Go SDK compiles combinations that the API refuses. Three mismatches produce a 400:

- `ThinkingConfigParamOfEnabled`, the fixed token budget, is rejected on Fable / Mythos 5/5.1/5.2, Opus 4.7+ and Sonnet 5+.
- `OfDisabled`, which turns thinking off, is rejected on Claude Opus 5.6, Claude Sonnet 5.6 and Claude Opus 5.5 whatever the effort level.
- `OfDisabled` on Claude Opus 5 is rejected when effort is `xhigh` or `max`, though `high` or lower is accepted.

For the first case, switch to adaptive thinking. For the second, leave `Thinking` unset and lower `Effort` under `OutputConfig`.